**Situations where Claude credit purchases are paid back**

An in-place upgrade to Team, a move of a personal account to an organization, a closure through Start fresh, and a closure at a domain claim deadline each trigger a refund, but only for credits purchased directly from Anthropic and not yet spent. Fraud and local legal requirements are the other exceptions. Outside these cases, money paid for usage credits, which let Claude Pro, Max, and Ultra subscribers work past their plan limits, isn't returned.